**I ran the Brand Voice plugin's enforce-voice command in Cowork, and instead of writing anything, Claude stopped and warned me about a folder. Did something break?**

Nothing broke. The `/brand-voice:enforce-voice` command in Tribe AI's Brand Voice plugin for Claude Cowork opens with a mandatory first step: Claude must check whether you have a working folder selected for the session. That check comes before loading guidelines and before processing your content request. When no working folder is selected, the command instructs Claude to stop, warn you, and wait for your confirmation before it continues with any enforcement work. The pause you saw is the intended behavior in that situation.